For test data, the anthropics/oncall-kit repository on GitHub includes invented incident threads that follow an alert through investigation, root cause, fix and resolution. One of them opens on a `runner-capacity` alert. The fictional responder looks at `runner.available` by pool and at autoscaler logs, and runs a read-only command:

```
kubectl get nodes | grep NotReady
```

A first guess of cloud quota is dropped because the quota dashboard is green. The thread then blames a kernel update for breaking cgroup limits on one pool, rolls back the node image and closes. This simulated chat is `test-fixtures/corpus/threads/INC-2025.md`, marked "FICTIONAL — test fixture".